**Worked example: a NetSuite connector request under the custom-connector skill**

This hypothetical case follows the rules in the custom-connector skill of Anthropic's Claude for Manufacturing plugin, which guides Claude in connecting a plant's systems to the plugin's skills.

A plant asks for a connector to NetSuite. The requester adds that write access could come in handy someday. Under the skill's instructions, Claude proposes read-only access, the narrowest scope that does the job. A write would need to be genuinely required and approved for a stated, current need, and a possible future use does not meet that test.

Before anything is created, Claude gives the plant's admin a plain account of what the connector will be able to reach. The order matters because the admin is granting access based on that account. If the scope turned out wider than described, the plant would stop trusting the connector request that came after it.

The requester then pastes a token into the chat to speed things up. The skill forbids Claude from accepting a credential in conversation in any form, whether pasted, typed or read back to check that it was copied correctly. Claude's instructed response is to say plainly that the token should be rotated. It makes no difference that nobody used it, because in the skill's view a credential that has touched a chat transcript does not become clean again.

Once the connector is working, Claude registers it with four concrete entries. The first lists the specific entities and fields it reaches, where writing only "NetSuite data" would fall short. The second states what it cannot do, and the third states how it refreshes. The last names each skill it now unblocks, which shows the requester the actual payoff.